**Q: When is it actually justified to have a Claude Code self-hosted runner register with Anthropic directly instead of through the Agent Proxy?**

Do it only when you need to, because it requires direct Anthropic API access that sessions can also use. Cases that call for it include these:

- You strip the `Authorization` header.
- The runner itself can't reach the self-hosted Agent Proxy, or only a wrapper script trusts the proxy's certificate authorities (CAs).
- A wrapper script, lifecycle hook, or service verifies, decodes, or exchanges the session token, checks the token's format, or sends it straight to the Anthropic API.
- Sessions start a runner of their own.

Without a need like one of these, leave the runner registering through the proxy.